Where a signup form is placed, how its fields can be reduced, how the opt-in copy reads, whether it is accessible and how signup quality is measured are the questions handled by one skill in the Claude marketplace plugin Shopify Sales & CRO Skills - Automations.app. Called shopify-embedded-forms, it drafts or improves an embedded form that is tied to a verified Shopify storefront page.